**Q: I'm designing a multi-agent system and figured I should adopt the most advanced architecture now so I don't outgrow it. Isn't that what Anthropic would suggest?**

No, Anthropic's advice runs the other way. In its April 10, 2026 article "Multi-agent coordination patterns: Five approaches and when to use them," Anthropic says it has seen teams choose patterns based on what sounds sophisticated rather than what fits the problem at hand. Its recommendation has three steps: begin with the simplest pattern that could work, watch where that pattern struggles, and evolve from there. Of the five patterns the article covers, Anthropic calls generator-verifier the simplest. In that pattern, one agent produces output and another evaluates it.